**The `sandbox.failIfUnavailable` setting in Claude Code**

`sandbox.failIfUnavailable` is a Claude Code setting that arrived in version 2.1.83 on March 25, 2026. It applied to one situation: the sandbox is enabled but cannot start. In that case the setting made Claude Code exit with an error. The behavior it replaced for those who used it was Claude Code carrying on and running unsandboxed.